`IZoomVideoSDKDelegate`, the session callback interface of the Zoom Video SDK for Linux, closes with four small groups in the API reference of the partner-built Zoom plugin (anthropics/knowledge-work-plugins). There are two canvas callbacks for failed subscriptions, three annotation callbacks, one video alpha channel callback and two file transfer callbacks, which differ in whether the file object is a send or a receive type.

```cpp
virtual void onVideoCanvasSubscribeFail(ZoomVideoSDKSubscribeFailReason fail_reason,
                                       IZoomVideoSDKUser* pUser, void* handle) = 0;
virtual void onShareCanvasSubscribeFail(ZoomVideoSDKSubscribeFailReason fail_reason,
                                       IZoomVideoSDKUser* pUser, void* handle) = 0;
virtual void onAnnotationHelperCleanUp(IZoomVideoSDKAnnotationHelper* helper) = 0;
virtual void onAnnotationPrivilegeChange(IZoomVideoSDKUser* pUser, bool enable) = 0;
virtual void onAnnotationHelperActived(void* handle) = 0;
virtual void onVideoAlphaChannelStatusChanged(bool isAlphaModeOn) = 0;
virtual void onSendFileStatus(IZoomVideoSDKSendFile* file,
                             const FileTransferStatus& status) = 0;
virtual void onReceiveFileStatus(IZoomVideoSDKReceiveFile* file,
                                const FileTransferStatus& status) = 0;
```